**My agent clearly fetched a web page, yet my worker hosts show no outbound request for it. Bug?**

That's expected. In Claude Managed Agents (beta), the web search and web fetch tools execute on Anthropic's side, not in the sandbox. This holds for a cloud environment, where Anthropic runs the sandbox, and for a self-hosted sandbox, where you run it.

Your worker, the program on your infrastructure, carries out the agent's bash and file tool calls and any custom tools it serves. A web fetch isn't among them, so the request to the site doesn't leave from your hosts. To limit which sites those two tools can reach, restrict the web search and web fetch domains rather than relying on your own network policy.